**The Analytics API in Claude for Government**

The Analytics API was added to Claude for Government, in beta, in release 2026.11.10.2. It returns an organization's usage and estimated cost down to each member, with names and email addresses included. The API is off until an owner or tenant administrator turns on **Analytics API** under Config > Admin Console.